**Reviewing a colleague's GitHub Actions file for `ant apply`. Why does it need two write permissions, an environment, and a path filter?**

Each setting has a specific job in a workflow that syncs Claude API resources from files:

```yaml
on:
  push:
    branches: [main]
    paths-ignore: [claude-lock.json]

jobs:
  apply:
    runs-on: ubuntu-latest
    environment: agents-prod
    permissions:
      id-token: write
      contents: write
```

The trigger applies on every push to `main`. Since the workflow itself commits the lockfile, `paths-ignore` keeps that commit from starting the workflow again. The `agents-prod` environment is one you protect in GitHub with required reviewers and a main-only restriction. `id-token: write` lets the job request the identity token used for Workload Identity Federation, and `contents: write` lets it push the `claude-lock.json` commit.